Staging and production live in separate workspaces at a hotel-housekeeping scheduler. A developer who must look at messages that Anthropic flagged plans to request one credential per workspace, and assumes that any teammate can do the requesting.

Both assumptions are off. On Claude Platform, the beta Safety Cases API (part of the Compliance API) serves the flagged messages that a Safety Case lists, a Safety Case being the record Anthropic sends for an organization to investigate and answer. Reading them takes an access token with the `flagged_messages:read` scope, and getting that token requires the admin role in the Claude Console organization.

A single token is enough for staging and production alike. It covers every workspace in its organization, even when it was obtained for one workspace, so tying it to staging doesn't narrow its reach. It can still read a message only if one of the organization's Safety Cases lists it.